A volunteer who maintains a community-garden plot scheduler finds three commented-out base URLs in an old environment file, left by people who each wired up Claude their own way. The hostname alone says what each line connects to.

| Host in the URL | What it means |
| --- | --- |
| `claude.googleapis.com` | Claude Models on Google Cloud (Anthropic managed), where Anthropic operates the Claude API |
| `aiplatform.googleapis.com` or another Agent Platform host | Claude Models on Google Cloud (Google managed), which Google operates as part of Google Cloud's Agent Platform |
| `api.anthropic.com`, called with an API key | Neither Google Cloud offering |

The other Agent Platform hosts are `aiplatform.us.rep.googleapis.com`, `aiplatform.eu.rep.googleapis.com` and `{region}-aiplatform.googleapis.com`. Because both Google Cloud offerings sit under `googleapis.com`, the volunteer has to read the part in front of it: `claude` points to Anthropic managed, and a name containing `aiplatform` points to Google managed.